A cap of 50,000 peaks applies to ATAC-seq data only when the dataset exceeds that number; peaks are then ranked by accessibility summed over cells and the top 50,000 are retained. Before the cap, `sc.pp.filter_genes` filters peaks at `min_cells=10` and the matrix is binarized; afterward, the result goes into the `"counts"` layer. Anthropic's bio-research plugin uses this sequence in its scvi-tools skill to ready ATAC data for MultiVI, the joint RNA and ATAC model.

```python
sc.pp.filter_genes(adata_atac, min_cells=10)
adata_atac.X = (adata_atac.X > 0).astype(np.float32)
if adata_atac.n_vars > 50000:
    peak_accessibility = np.array(adata_atac.X.sum(axis=0)).flatten()
    top_peaks = np.argsort(peak_accessibility)[-50000:]
    adata_atac = adata_atac[:, top_peaks].copy()
adata_atac.layers["counts"] = adata_atac.X.copy()
```